**Q: We set `mcp-client-2026-09-15` on the opening request only, thinking the API would remember our MCP server's tools afterward. Is that how it works?**

The reuse depends on what you send back. Under this beta, offered on the Claude API and Claude Models on Google Cloud (Anthropic managed), a response for which the API fetched a server's tool list starts with an `mcp_tool_listing` block for that server. Replay the assistant message just as it arrived, those blocks included, and later requests use the list from the history instead of querying the server again. The header is required on every request that carries such a block, so sending it only once is not enough.